A build engineer named Tomás runs an agent that packages a web app. He has turned on command sandboxing in the TypeScript Agent SDK, and he wants the packaging commands to be able to save finished bundles in a shared output folder, `/srv/artifacts`.

The property that grants this is `allowWrite`, part of `SandboxFilesystemConfig`, the type of the `filesystem` setting inside the `sandbox` option. It lists file path patterns that are allowed write access in sandbox mode. Its default is `[]`, so no pattern is listed until he adds one:

```typescript
import { query } from "@anthropic-ai/claude-agent-sdk";

for await (const message of query({
  prompt: "Package the app into /srv/artifacts",
  options: {
    sandbox: {
      enabled: true,
      filesystem: { allowWrite: ["/srv/artifacts"] }
    }
  }
})) {
  if ("result" in message) console.log(message.result);
}
```

Write restrictions go in a separate list, `denyWrite`.